Managing Neon projects and databases is the job that one Claude marketplace listing assigns to the `neon-postgres` agent skill together with the Neon MCP Server. A user looking for that skill and that server will find both named on the page claude.com/marketplace/plugins/neon, which describes the plugin titled Neon.